A reviewer on a design committee sees high predicted scores for a dozen binders and asks what a meaningless sequence would have scored in the same setup. The binder-gauntlet skill in Anthropic's anthropics/life-sciences repository makes that comparison a requirement. Every validation protocol is first run on positive and negative controls through the same pipeline as the designs, and their numbers are reported beside the designs'. Its reason is that "A pipeline that cannot separate a known binder from a scrambled sequence is not evidence." Controls are check A3: positives include a natural partner or known binder from a deposited complex if one exists, and negatives include composition-preserving scrambles of several designs. They run early, and again through each protocol the first time it is used, so every later number has a reference.